# Decision Guide: Three Failure Symptoms in a Zoom Meeting SDK Linux App

The Zoom plugin, a partner-built Claude plugin in Anthropic's knowledge-work-plugins repository, includes a preflight runbook for Meeting SDK integrations on Linux. Its fast decision tree maps three symptoms to their likely causes.

**Do you see a 401 or a signature error?** Look at three things: the claims in the backend signature, time skew (clocks that disagree), and a mismatch in the app credentials.

**Does the UI load while the join fails?** The runbook points to a wrong role, a wrong ZAK or a wrong password field, or else to invalid meeting data. A ZAK is the credential that the runbook lists for host start flows.

**Do events behave randomly?** The suspects are listeners that were attached multiple times or detached too early.

The first two branches concern items on the runbook's list of required credentials, so it helps to read them together:

| Required item | Branch that involves it |
|---|---|
| Meeting SDK app credentials (Client ID/Secret) | 401/signature errors, as a credentials mismatch |
| Backend-generated Meeting SDK signature/JWT | 401/signature errors, as a problem with the claims |
| Meeting identifiers (`meetingNumber`, password) | UI loads but cannot join |
| ZAK, for host start flows when needed | UI loads but cannot join |

The third branch names no credential at all. When event behavior is erratic, the decision tree directs attention to how often listeners are attached and how soon they are detached.